`ANTHROPIC_AWS_WORKSPACE_ID` and `AWS_REGION` are environment variables that SDK clients for Claude Platform on AWS read automatically. The first holds your workspace ID, and the second holds the AWS region of that workspace. Set them in the shell, substituting your own values for the examples:

```bash
export ANTHROPIC_AWS_WORKSPACE_ID='wrkspc_01AbCdEf23GhIj'
export AWS_REGION='us-west-2'
```